Ahead of payment, a supplier's bill can be tested against the terms of the contract. Do the unit prices match the contract prices, allowing for any price review clause? Are there extra charges, and does the arithmetic of the lines and the tax hold? These are among the checks run by orla-recipe-bill-vs-contract, a skill in Orla Finance Ai Recipes, which is a plugin listed on the Claude marketplace.